Ingrid is adding "yes" and "no" buttons to an internal portal so that budget owners at her engineering firm can answer staff who want a higher Claude spending cap. She planned one response handler for both buttons.

The Anthropic Python SDK provides `approve` and `deny` on the beta resource for spend limit increase requests, and their return types differ:

```python
increases = client.beta.organization.spend_limits.increase_requests
approved = increases.approve(spend_limit_increase_request_id, **params)
denied = increases.deny(spend_limit_increase_request_id, **params)
```

`client` is the SDK client, the first argument identifies the request being decided, and `params` holds further request parameters. Each button triggers one of the two calls. `approve` sends POST /v1/organizations/spend_limit_increase_requests/{spend_limit_increase_request_id}/approve and returns `IncreaseRequestApproveResponse`. `deny` posts to the same path ending in /deny and returns `BetaSpendLimitIncreaseRequest`. Ingrid's handler therefore has to deal with one type after an approval and another after a denial.